To review a single GoHighLevel contact in full, a user needs the details, tags and owner alongside the notes, tasks, visits, deals and last message. Contact Manager for GoHighLevel, the Claude plugin made by MakeBox AI, gathers all of these onto one page and, once approval is given, adds a note. The skill responsible is called `contact-card`.